**EndConversation in subagents and background tasks (Claude Code)**

EndConversation, the Claude Code tool that ends the current session, is never given to subagents, the helpers that handle a task in their own context window. Background tasks are treated differently. A background task that shares the main conversation's tool list does see the tool, but a call to it from there ends nothing.